Giving Claude Tag a Sentry credential is one part of the setup; Claude also needs to know how to call Sentry's API. That knowledge comes from a plugin. When you add the Sentry connector in Claude Tag, pair it with the Sentry plugin from Anthropic's plugin marketplace, either by leaving the plugin box selected if the connect form offers it or by adding it on the Skills and plugins tab.